# Two kinds of memory in Claude Desktop on 3P

Claude Desktop on third-party (3P) stores Claude's notes on the device in two places. The user's own notes sit under `local-agent-mode-sessions/.../memory/memory/`. Each project has a separate store under `local-agent-mode-sessions/.../spaces/<projectId>/memory/`.

**Writing follows the place of work.** A task inside a project, scheduled or not, reads and updates the project's memory and leaves the files in the user's store unchanged. Chat follows a similar rule in version 20.3155.0 or later: a conversation outside a project reads and updates the user's memory, and a conversation inside a project reads and updates the project's memory. Earlier versions, and Claude for Government, use memory in Chat only for conversations inside a project.

**Reading crosses the boundary by default.** In version 20.10192.0 or later, a project shares memory with the user's chats and tasks outside it, scheduled tasks included. While working in the project, Claude can consult the user's notes. While working outside it, Claude can consult the project's notes. This crossing is read-only in both directions, so notes on the other side are never changed. Two cases are excluded: in a project chat, and in a project's Chat conversations in Claude for Government, Claude reads the project's memory and nothing else.

**Viewing and editing happen on different screens.** The **Memory** row on a project's page shows that project's memory files. A click opens a file for reading, and a right-click followed by **Copy path** gives its location on the device. Editing or deleting a project's notes is done from **Claude's memory** in **Settings**.